**Pause bootstrap fetching without deleting the URL?**

*New to this. I want a test machine running Claude Desktop to stop pulling settings from our bootstrap server for a while, but I'd rather not remove the address and retype it later.*

Set `bootstrapEnabled` to `false`. This boolean key, available since Claude Desktop 1.10628.0, defaults to `true`, which makes the app fetch and apply settings from the bootstrap config URL at launch. Turning it off keeps the URL saved but skips the fetch:

```json
{
  "bootstrapEnabled": false,
  "bootstrapUrl": "https://config.example.com/bootstrap"
}
```

The key is MDM only, so it belongs in an MDM profile or the local configuration file. Returning it from the bootstrap server has no effect, because the app ignores it there.